A bookshop inventory app already shrinks its own shelf photos with a Python function before sending them to the Claude API. A branch store's photos now bypass that step, and the developer wonders whether finding book spines in them needs new sizing math.

It doesn't. The same `resized_size` reference helper, kept in your own code, also works after the response. Give it the uploaded photo's width and height and the limits of the called model's resolution tier, and it returns the dimensions of the image Claude processed. Divide Claude's pixel coordinates by those. The defaults are for the standard tier; high-resolution-tier models need `max_edge=2576` and `max_tokens=4784`, and the wrong pair silently shifts every coordinate.

```python
import math

def count_image_tokens(width, height):
    return math.ceil(width / 28) * math.ceil(height / 28)

def resized_size(width, height, max_edge=1568, max_tokens=1568):
    def fits(w, h):
        return (
            math.ceil(w / 28) * 28 <= max_edge
            and math.ceil(h / 28) * 28 <= max_edge
            and count_image_tokens(w, h) <= max_tokens
        )

    if fits(width, height):
        return (width, height)
    if height > width:
        resized_h, resized_w = resized_size(height, width, max_edge, max_tokens)
        return (resized_w, resized_h)

    aspect_ratio = width / height
    lo, hi = 1, width
    while lo + 1 < hi:
        mid = (lo + hi) // 2
        if fits(mid, max(round(mid / aspect_ratio), 1)):
            lo = mid
        else:
            hi = mid
    return (lo, max(round(lo / aspect_ratio), 1))

print(resized_size(1075, 1520))  # (924, 1307)
```